The Zoom plugin's Virtual Agent iOS reference map, a file in Anthropic's knowledge-work-plugins GitHub repository, includes a remark on naming in the Zoom Virtual Agent iOS samples. It reads: "Message handler constants in sample code still use legacy naming." The remark is one of three patterns that the partner-built plugin's map lists as observed in the samples.